`principal_id` on a `design_project_member_added` activity identifies the member who was granted access to a Claude Design project. In the Claude Compliance API feed (`GET /v1/compliance/activities`), its form depends on `principal_type`. For "account" (a user), it is a tagged user ID such as "user_01HX...". For "compartment" (a named access group), it is the group's identifier. For "trusted_service" (an authorized agent), it is the service's identifier.